**Q: I put `disableClaudeAiConnectors: true` in my own settings, but my local session in the Claude desktop app still has connectors. I thought any settings scope worked?**

Any scope works for connectors that Claude Code fetches itself, as in the terminal. The Claude desktop app's local and SSH sessions follow different rules, because the desktop app delivers the connectors to them. In those sessions, `disableClaudeAiConnectors` applies only when it comes from the managed settings that reach that session, so your personal settings have no effect. It also requires Claude Desktop v6.6395.0 or later.

Even with both conditions met, you may still see a few connectors. Some that Anthropic adds with no sign-in, such as Claude Docs, stay on in the desktop app's local and SSH sessions.